**Q: Where did the small findings go? `/code-review` in VS Code used to list minor things, and now I don't see them.**

Claude Code 2.1.352 changed this on purpose. In `claude -p` and in VS Code, when `/code-review` runs on Opus 5.5 or Fable at an effort level below max, it looks for missed bugs and hides minor findings. The change is tied to those two surfaces, those models and that effort range.

Two flags show the hidden findings again: `--include-nits` and `--include-pre-existing`. For example:

```
/code-review --include-nits
```

If you run reviews through `claude -p` on Opus 5.5 or Fable below max effort, expect the same behavior there and pass one of those flags when you want the minor findings listed.